**Q: Need the million-token context window in a TypeScript Agent SDK session. What do I set?**

Set the `model` option, in one of two ways. The first is to name a model that has a 1M-token context window by default, such as `claude-opus-5-5`; its sessions compact near 400K tokens by default. The second is to name the `[1m]` variant of a model that has such a variant, such as `claude-opus-4-6[1m]`:

```typescript
import { query } from "@anthropic-ai/claude-agent-sdk";

for await (const message of query({
  prompt: "Hello",
  options: { model: "claude-opus-4-6[1m]" },
})) {
  console.log(message);
}
```

For the first approach, replace the string with `"claude-opus-5-5"`.